A backend engineer at a publishing house runs a non-blocking job that goes through many pages of results. She needs to handle each item as it arrives, learn when the whole run is done, and quit once she finds the record she wants. Her old code stopped fitting after she upgraded to Anthropic Java SDK 2.0.0.

That release, dated 2025-05-22, changed how `AutoPagerAsync`, the asynchronous auto-paginator, is used. Three methods on the returned object cover her needs:

```java
// pager is the returned AutoPagerAsync object
pager.subscribe(item -> handle(item)); // called back for each page item
pager.onCompleteFuture();              // completes once all items are processed
pager.close();                         // stops auto-paginating early
```

`.subscribe(...)` delivers the items, `onCompleteFuture()` hands back a future that signals the end of processing, and `.close()` ends the pagination before the last page. The `handle` call is her own method.